**Decision guide: fetch transparency log keys every run, or hold them locally**

A verifier for the Access Transparency transparency log (beta, Compliance API) needs public keys to check checkpoints, the signed statements that commit to the log's contents. Both approaches below are allowed.

**Option A: fetch on every run.** Each run calls `GET /v1/compliance/transparency_log/keys` with the `x-api-key` and `anthropic-version` headers. The JSON reply carries `type` (always `transparency_log_keys`), `origin` and the `log_keys` array.

**Option B: hold the set locally.** The verifier stores the keys and goes back to the endpoint when a signature line carries a `key_hash`, the 4-byte key selector, that it has no entry for.

The options behave differently under the two ways that keys change:

| Change | What happens | Option A | Option B |
| --- | --- | --- | --- |
| Planned rotation | From some checkpoint on, the new key signs instead of the old one. It is listed in `log_keys` before its first signature. | Sees the key ahead of the cutover | Re-reads at the first unknown `key_hash` |
| Added key | A further key signs beside the current one. `log_keys` lists it after it starts signing. | Sees the key in `log_keys` once signing has begun | Re-reads at the first unknown `key_hash` |

Earlier keys remain in `log_keys` through a planned rotation, so a checkpoint saved before the cutover still verifies afterward.

Two duties apply whichever option you pick. Treat the response's `origin` as informational, and compare each checkpoint with the origin you derive as `axt.anthropic.com/<organization UUID>`, using the UUID from the Claude Console. Also check keys against the fingerprints that Anthropic publishes outside the API, because a key missing from that table is not legitimate, whatever the endpoint returns.